**`data_refreshed_at` in the Claude for Government Analytics API**

`data_refreshed_at` is the response field that gives the time up to which the figures run in the Claude for Government Analytics API (beta). Figures are one to two hours behind, so a request sent at 15:30 UTC returns usage up to 14:00. If a row's `ending_at` is later than `data_refreshed_at`, the row covers only part of its period and should be read again later. A `null` value means that no usage in the requested range is available yet.

```json
"data_refreshed_at": "2026-11-07T04:00:00Z"
```